Hana administers accounts for a university research institute. She has told OneLogin all about Claude, but the Claude side still knows nothing about her OneLogin, and the setup screen is asking for a file she hasn't seen.

That file is the Issuer URL metadata, which gives Claude the details of OneLogin as the identity provider for single sign-on (SSO). Getting it across takes two actions:

1. In the OneLogin Admin portal, open the Claude app, go to the **SSO** tab, and download the Issuer URL metadata.
2. Switch to the WorkOS setup flow in the Claude organization's settings and upload the metadata when prompted.

Hana has both windows open side by side, so the handoff is quick. The step is part of configuring SAML for Claude Team plans, Enterprise plans and Console organizations with a parent organization.